**Ending a trial of a different participation mode**

After a team tries another way for Claude to take part in a Slack channel, the channel stores that choice as its `reply_mode`. Rolling back through the Claude Tag API (beta, Claude Enterprise organizations) means writing a value, not removing one. A request with `null` returns `400` because a mode is stored. The request that succeeds in restoring Claude's default stores the mode shown in claude.ai as **Respond automatically**, which is `{"type": "automatic"}`.